**The definition of a breaking change in the Anthropic Terraform provider's REVIEW.md**

REVIEW.md in anthropics/terraform-provider-anthropic tells reviewers to treat the base branch of a pull request as already released. It names three things a provider has to stay compatible with: the configurations people wrote, the state Terraform recorded for them under the old provider, and what an apply did. A breaking change is then anything that makes one of those three work worse with a provider built from the pull request's head than with one built from the base.